**Q: I don't use OpenSciEd. So the lesson-planning skill ignores OpenSciEd materials completely for my science plans, yes?**

Not quite: they inform the design but stay out of the plan's wording. When a teacher is "not OSE-confirmed", meaning the conversation shows no signals of OpenSciEd (OSE), Anthropic's `k12-lesson-plan-creation` skill tells Claude to use the OpenSciEd materials in the Learning Commons Knowledge Graph as an HQIM (high-quality instructional materials) design exemplar. Claude draws on their phenomenon selection, practice foci and task logic to calibrate quality, then writes original content. The plan must not use OSE-specific terminology. That means no "consensus model", no driving question framing, and no OSE unit or lesson references.